Priya runs support tooling at a logistics startup. After every wording change to her ticket-routing prompt, she reads a handful of tickets by eye and hopes nothing broke. She wants a before-and-after number for each team.

Managed Agents (beta in the Anthropic Python SDK, under `client.beta`) stores each prompt change as an immutable agent version, so both prompts can take the same test. The Claude Cookbook prompt versioning tutorial, published April 7, 2026, does this with a helper `score(version)`, which runs every labelled ticket through a session pinned to that version and returns correct and total counts per team.

```python
v1_scores = score(version=1)
v2_scores = score(version=agent.version)
for team in sorted(v1_scores):
    c1, n1 = v1_scores[team]
    c2, n2 = v2_scores[team]
    flag = " <-- regressed" if c2 < c1 else ""
```

Here `agent` is the result of `client.beta.agents.update`. Any team whose correct count dropped is flagged.